**Where quoted machine hours come from**

Machine hours for a quote in Claude for Manufacturing are derived from two kinds of data, and both attach to the consolidated dataset through existing identifiers, with no seventh join key needed. Part is the join for one of them, the routing. Production work order together with part is the join for the other, operation actuals. Although work center is held as a pair like a key, it gets mapped and is not used to join. The skill that consumes these two inputs is `quote-build`.